A platform engineer runs Claude Desktop through her company's gateway. Her developers let Claude work in Auto mode, and she would like the provider behind the gateway to take a look at the riskier actions.

Claude Desktop v4.16336.0 (2026-11-03) added a setting for this in third-party (3P) deployments: `inferenceGatewayAutoModeServerChecks`. When it is on, the provider behind the gateway checks risky Auto mode actions. The setting is off unless an administrator turns it on, so updating alone changed nothing for her team.

She should know two things before enabling it. The check works by sending the provider session details, such as folder paths and a user name. The setting was also introduced as temporary, so her configuration shouldn't treat it as a permanent fixture.